Olu runs the tooling for an online shop's engineering group. He dislikes spending review effort on code that doesn't even compile, and his team has already written its own helpers for house conventions. He needs to know whether a new review plugin fits alongside both concerns.

The PR Review Toolkit (`pr-review-toolkit`) is a plugin in Anthropic's `claude-plugins-official` repository with six specialized pull request review agents. Its README says the plugin works well with build-validator, which runs the build and tests before review. The README also names project-specific agents as a good pairing, meaning that the toolkit's agents can be combined with a project's own custom agents.

Following that, Olu can have build-validator run the build and tests first, then bring in toolkit agents such as code-reviewer alongside the custom agents his team already keeps.